**Why does `git worktree remove` refuse to delete my background session's worktree?**

I sent a Claude Code session to the background, and git won't let me remove its worktree while it's still going. Is something corrupted?

Nothing is broken. Claude Code holds a `git worktree lock` on the worktree it created for a backgrounded session for as long as that session runs. The lock makes `git worktree remove` refuse, and it also makes Claude Code's periodic sweep, the job that removes old subagent and background-session worktrees, leave the directory alone.

Worktrees that Claude Code creates for agents get the same kind of lock. It stops concurrent cleanup from deleting the worktree during the agent's first run, meaning before any resume.